Each call from a support bot belongs to some conversation, and the bot's OpenTelemetry tracing can say which one. The Anthropic Python SDK handles this per call through a client copy. Unpack the existing settings from `client.open_telemetry`, add `conversation_id`, and hand the result to `client.with_options()`. Skipping the unpacking loses the other settings on the copy, since the new value takes the place of the entire option.

```python
traced = client.with_options(
    open_telemetry={**client.open_telemetry, "conversation_id": "conv_42"}
)
message = traced.messages.create(
    model="claude-opus-5-6",
    max_tokens=1024,
    messages=[{"role": "user", "content": "Hello, Claude"}],
)
```